**I've always shouted in capitals to get Claude to use my skills and tools. Isn't that still best practice on Claude Opus 4.5?**

On that model it can backfire. Claude Opus 4.5 and Claude Opus 4.6 are more responsive to the system prompt than previous models. Forceful wording was a fix for undertriggering, where a model used a tool or skill too rarely. With these two models, the same wording might cause overtriggering, where the tool or skill is used more often than it should be.

The fix is to soften any aggressive language. Replace this:

```text
CRITICAL: You MUST use this tool when...
```

with ordinary phrasing:

```text
Use this tool when...
```

Go through your system prompt for other emphatic instructions written to reduce undertriggering, and tone those down the same way.